The BiggerPockets plugin for Claude runs seven deal calculators: buy-and-hold rental, BRRRR, fix-and-flip, wholesale, rehab estimate, mortgage payment, and the 70% rule. According to its Claude marketplace listing, these are the same real estate calculators that investors use on BiggerPockets.com. Access comes with a condition, since the calculators require either BiggerPockets Pro or an active free Pro trial.